An auction house's catalog builder must not start laying out pages until Claude has finished all the lot descriptions, which were submitted in bulk. The current Go workaround sleeps for a fixed hour and hopes that the work is done.

A fixed sleep is unreliable with the Message Batches API on Claude Platform: most batches complete within 1 hour, but processing can take up to 24 hours. The Go SDK pattern is to poll, fetching the batch repeatedly until its status is ended:

```go
for {
    batch, err = client.Messages.Batches.Get(ctx, batch.ID, anthropic.MessageBatchGetParams{})
    if err != nil {
        log.Fatal(err)
    }
    if batch.ProcessingStatus == anthropic.MessageBatchProcessingStatusEnded {
        break
    }
    fmt.Println("processing:", batch.RequestCounts.Processing)
    time.Sleep(60 * time.Second)
}
```

The 60-second pause is an example interval between calls. `batch.RequestCounts.Processing` holds the number of requests still being processed, which gives the catalog team a progress figure for their logs.